**What sits at the other end of the endpoint setting**

Settings in claude.ai can switch inspection on and point it at a URL, but a running service must receive those calls and return verdicts. For a Claude Enterprise organization, the only kind with access to Inference hooks, that service is the AI security server, which answers allow or deny for prompts and tool calls by default. Host it on a domain you control, and don't test through a tunnel. The work of building this server is what makes up an Inference hooks integration.